A wedding-photography platform archived its holiday-promotion agent in January and paused two others. Now a disk failure means rebuilding its self-hosted Claude Managed Agents server from a December backup, and the runbook says simply "restore, then start."

That order is risky. Restoring a backup undoes pauses and archives of scheduled deployments made after the backup was taken, so schedules can restart. In this case the December promotion and both paused jobs would come back active and could begin starting sessions again.

The developer adds a step between restoring and starting: pause the restored schedules before starting a server. Afterward, an administrator can archive the promotion again, and the creators of the jobs that should keep running can unpause them, since only a creator can unpause.